The token copied from a tunnel's **Connection** section in the Claude Console is set in the shell as `TUNNEL_TOKEN`, and one container in the MCP tunnels quickstart (Claude Platform, research preview) receives it from there. That container runs `tunnel --no-autoupdate run --url http://localhost:8080`, where 8080 matches the proxy's listen port. It also sets `network_mode: "service:mcp-proxy"`, which names the proxy service. Its image is `cloudflare/cloudflared`, pinned by digest, and its service name in `docker-compose.yaml` is `cloudflared`.